**Q: Our authorization server is hooked up to Claude Tag and the bundle covers our channel. Does Claude just figure out what our internal API does now, or do I have to explain it somewhere?**

You need to explain it. The connection gives Claude authenticated access to your API hosts, but Claude also has to know what those APIs are for. An admin should add a line to the custom instructions of the scope where Claude will use the connection. For example:

```text
The internal orders API is at https://api.example.com; see GET /openapi.json for what it offers. Authentication is already set up.
```

That line names the API's purpose and host, points Claude to a description of its endpoints, and says that credentials are already handled. Replace the host and description with your own.